# Troubleshooting sign-in and verification in Claude for Government

These entries are for tenant administrators who manage the Identity and access page of a Claude for Government tenant.

**Nobody can sign in, including tenant administrators.** Sign-in is turned off for everyone while Anthropic finishes the tenant's initial setup, and also when Anthropic has deactivated the tenant. Only Anthropic can change either state. If a tenant administrator can already sign in, initial setup is finished.

**Verify now fails right after the DNS TXT record was published.** Domain verification depends on that record being live, and DNS changes take time to propagate. Wait a short while and click **Verify now** again. After it succeeds, do not delete the record; it should stay in place while the agency is using Claude for Government.

**Claude Desktop connected without showing the identity provider's page.** With single sign-on connected, sign-ins are redirected to the agency's provider. A second sign-in from the same browser within a few minutes may skip that redirect. Connecting Claude Desktop just after signing in on the web is one such case.

**An OpenID Connect (OIDC) connection does not pass Test sign-in.** Compare the **Authorization URL**, **Token URL**, **Issuer** and **JWKS URL** fields with the provider's OpenID Connect discovery document, found at an address ending in `/.well-known/openid-configuration`. All four are meant to be exact copies. With Microsoft Entra, confirm that the Issuer ends in `/v2.0`. While single sign-on is failing, Primary Owners and tenant administrators can use the emailed sign-in link.